**Q: New to agent prompting here. What does the "careful" prompt in the agent-sdk-workshop customer-support breakout actually tell the agent to do?**

The careful prompt is the starting `SYSTEM_PROMPT` in `config.py` for the customer-support breakout of Anthropic's agent-sdk-workshop. It includes these three instructions:

- "Look up the customer — their plan tier and history affect what you can offer"
- "Search the knowledge base — most questions have a documented answer"
- "If it requires account changes, refunds, or engineering work, add a note explaining your reasoning"

On ticket T-1050, a refund request for a supposed duplicate charge, each instruction has a visible effect. The first reveals the past-due account, the second finds the article `kb-duplicate-charges`, and the third leaves a record that a human reviewer can verify.